**Q: Who's the Cortellis CMC Intelligence connector for Claude meant for, and what's it supposed to do for them?**

Life sciences and regulatory teams are the intended users. The Cortellis CMC Intelligence connector links Claude to Clarivate's global regulatory CMC content, and its Claude marketplace listing says that it delivers "fast, transparent, and compliant insights." Three benefits are claimed for the people who use it: accelerating research, reducing manual effort and making better-informed decisions. These are the listing's own statements about the connector. The content involved concerns pre- and post-approval requirements for small molecule and biologic drug products.